A guardrail, in an eval hill-climb on a Claude-powered app, is any recorded metric other than the one that the goal targets. The loop of editing the app and re-running the eval treats each guardrail as a constraint: it must not regress outside noise. It is not something the loop sets out to improve. With a goal of lowering `cost_usd`, for instance, a recorded accuracy score acts as a guardrail and only has to stay steady. Which metrics become guardrails follows directly from the goal chosen at the start.